Oracle NetSuite and Autodesk Fusion are both rated "1 — supported" in the known-systems registry of the Claude for Manufacturing plugin, the table in `known-systems.md` that assigns access tiers to plant systems. NetSuite is reached through a vendor-native read-write MCP (Model Context Protocol) server; since NetSuite is heavily customized per account, the registry says to expect custom fields. Fusion is a first-party integration, and it works with the desktop app only.